**Retry or give up on a cloud transcript**

A biotech lab's notebook system attaches cloud session transcripts to experiment records. Whenever a fetch returns `Remote session not found.`, the code retries a fixed number of times and then quits. That wastes calls on some sessions and abandons others too early.

The Compliance API lets the code decide from the session's state. After the 404 `not_found_error`, confirm the session ID and its `status` in the list of remote sessions, which run in the cloud:

```text
GET /v1/compliance/apps/sessions/remote
```

Then act on the result:

- **Listed as `pending`:** the session has no transcript yet. Retry `GET /v1/compliance/apps/sessions/remote/{session_id}/messages` after it leaves that status.
- **No longer listed:** the session has been deleted, and its transcript is not retrievable.

Replacing the fixed retry count with this check keeps pending sessions queued and ends attempts on deleted ones.